**I assume the New Relic connector for Claude has plain get and list tools too, not only the analysis ones. True?**

True. The New Relic connector for Claude includes six retrieval tools whose names start with `get_`:

- `get_dashboard`
- `get_distributed_trace_details`
- `get_entity`
- `get_log_statistics`
- `get_metric_statistics`
- `get_synthetic_check_statistics`

It also has four listing tools whose names start with `list_`:

- `list_alert_conditions`
- `list_alert_policies`
- `list_available_new_relic_accounts`
- `list_change_events`

Between them they cover dashboards, traces, entities, statistics, alerts, accounts and change events. What these tools return is bounded by your permissions, since Claude sees only the accounts and data your New Relic user can access.